**Q: Our agency keeps everything in Omnicasa. Is there any way to get at that data from Claude without copying and pasting it all day?**

Yes. The Claude marketplace lists a plugin called Omnicasa, named after the real estate CRM it works with. Once added to Claude, it lets you work with your Omnicasa real estate data inside Claude. The listing names five kinds of data: your agenda, properties, contacts, tasks and messages. Access goes through your existing login, since you sign in with your Omnicasa account. The plugin's marketplace page has an "Add to Claude" button for adding it.